Three presets sit in a knitting pattern resizer's config for how much the model may reason: 500, 2,000 and 4,000 tokens, all under an output cap of 4,000. The app reaches Claude through Anthropic's OpenAI SDK compatibility layer, sending `thinking` as `{"type": "enabled", "budget_tokens": N}`.

Only the middle preset obeys the rules. `N` must be at least 1,024, which excludes 500. It must also be less than `max_tokens` or `max_completion_tokens`, whichever the request sets, so 4,000 under a 4,000 cap doesn't qualify.

The presets won't matter on every model. Some models reject `enabled` in the native Claude API, and for those the layer converts `enabled` to adaptive thinking. There, `budget_tokens` must still be present but has no effect. Claude 5 and later models and Claude Mythos Preview think by default, so the `thinking` field is omitted for them.